The owner of a small design studio handles every contract alone and has no lawyer to call. Setting up the ai-governance-legal plugin from Anthropic's claude-for-legal repository, he picks "Non-lawyer without regular attorney access" and wonders where he would even find one.

For that answer, the plugin's cold-start interview adds directions. It calls the professional regulator's referral service the fastest starting point for finding an attorney, solicitor, barrister or other authorised legal professional. That means the state bar in the US, the SRA or Bar Standards Board in England & Wales, the Law Society in Scotland, Northern Ireland, Ireland, Canada or Australia, or the equivalent in his jurisdiction. It says many offer free or low-cost initial consultations. Small businesses like his are also pointed to local law school clinics and SCORE mentors, and individuals are pointed to legal aid organizations.